Kwame's agency operates separate MCP tunnels for staging and production. He wants to replace the secret on staging alone and is unsure how his existing script tells Anthropic which tunnel is meant.

The Rotate Tunnel Token endpoint of the Claude Admin API identifies its target in the URL. It has a single path parameter, `tunnel_id`, a string holding the ID of the Tunnel whose token is rotated:

```
POST /v1/organizations/tunnels/{tunnel_id}/rotate_token
```

Kwame substitutes the staging tunnel's ID for `{tunnel_id}`. The call invalidates that tunnel's current token for new connections and returns a fresh one. The request body plays no part in choosing the tunnel; its optional `reason` field only records why the rotation happened.

Because the endpoint is deprecated and due for removal after a migration window, his script will eventually need to move to `/v1/tunnels` on the Claude API.